**Allowing the forward proxy without cutting live connections**

A hotel chain's front-desk staff rely on a reservations MCP server that Claude Enterprise reaches through a Helm-installed MCP tunnel. The chart's egress policy limits outbound connections. The operator must route the stack through a new company proxy without dropping the pods that are serving traffic.

With the egress policy, the forward proxy has to be allowed, and the method depends on the install. A new install gives `networkPolicy.egress.anthropic` the proxy's IP ranges and port:

```yaml
networkPolicy:
  egress:
    enabled: true
    anthropic: {port: 3128, cidrs: [10.20.0.15/32]}
```

The hotel's stack is already running, and a new `anthropic` value can cut the old pods' connections. So the operator leaves `anthropic` unchanged until a second egress policy change, and for now adds the proxy as an entry under `networkPolicy.egress.mcpServers`:

```yaml
- {cidr: 10.20.0.15/32, port: 3128}
```